**Delivering a slow tool's outcome once it is ready**

Your `run_tests` tool took minutes, and you already told Claude it was running by answering call `toolu_01` with a `"running"` status. The outcome travels in the next `user` message as another `tool_result` that reuses that same `tool_use_id`. When it is the final outcome, `status` can be left off. Async tools on the Claude Messages API call this block a late result; here it follows the answer to a `wait` call:

```json
{
  "role": "user",
  "content": [
    { "type": "tool_result", "tool_use_id": "toolu_02", "content": "A result arrived." },
    { "type": "tool_result", "tool_use_id": "toolu_01", "content": "Job 12 has finished." }
  ]
}
```